**A helper's name collides with the platform's**

A newsroom fact-checking desk once created a helper agent, named it `anthropic.advisor`, and listed it among its lead agent's helpers. Turning on the built-in consulting model now returns a 400.

In Claude Managed Agents (beta), the advisor is a model the session's primary thread can consult mid-turn. Enabling the `advisor` setting reserves the name `anthropic.advisor`. While it is enabled, the `predefined_agents` list of `subagents` and the one of `workflows` can't hold an agent literally named that, and the request is rejected with a 400 validation error. The desk needs to drop that helper from the list or list one with a different name.

The advisor itself can't go in either list. It is configured only through its own setting in the `multiagent` block:

```json
{ "advisor": { "type": "enabled", "model": "claude-opus-5-6" } }
```

Advisor models aren't offered on Amazon Bedrock.